On her second day at a travel startup, Amara is told to get the accessibility checker working with her coding agent. She has added the plugin, Deque's Axe Accessibility from the Claude marketplace, but the server it includes is not yet connected, and she does not know where to begin.

Getting started is the job of the plugin's `mcp-setup` skill. It is meant to be used when a user asks to "set up Axe MCP", "configure the Axe MCP Server", "install axe accessibility tooling", "connect Axe MCP" or "authenticate axe". Those phrases cover installing, configuring, connecting and authenticating. The Axe MCP Server is the component of the plugin that runs on the user's own computer and supplies the `analyze` and `remediate` tools. Amara can begin by typing "set up Axe MCP", or ask to "authenticate axe" if that is the step she is stuck on.